Code that builds per-session overrides for Claude Managed Agents might fill unused fields with `null`, expecting them to be ignored. In an `agent_with_overrides` object, `null` asks for the field to be cleared, and a session's model isn't clearable under any condition. A session that should keep the agent's model leaves the key out entirely. When `model: null` is sent, session creation is rejected with status 400 and the error `agent_model_required`.